A Claude Console organization is the home of every OAuth app for signing in with Claude (beta). A claude.ai organization can't serve this purpose. Two conditions apply: the organization must be on the first-party Claude API (`api.anthropic.com`), and you must hold the Admin role in it. Teams whose only access to Claude is through a cloud platform create a separate organization on the Claude API to hold the app.